A release pipeline at an energy utility upgrades the Helm chart first and loads secrets in a later step. The developer has just moved a meter-reading support agent to the company's model gateway, and after the rollout the new pod of the self-hosted Claude Managed Agents server doesn't start.

The order of the steps is the problem. On Kubernetes, the gateway's long-lived key must be in the `cma-server-upstream` Secret before `helm install` or `helm upgrade` runs, because a new server pod doesn't start while the Secret lacks it. The pipeline should store the key first and run Helm second.

Check the Secret's name as well: when the server values file has `earlierNames: true`, the Secret has another name, and the key goes there. A Docker Compose install doesn't use this Secret. There, you pass the variable that holds the key to the server instead.